**Decision guide: troubleshooting the hookify plugin**

Hookify, a Claude Code plugin in Anthropic's claude-plugins-official repository, builds hooks from markdown rule files that pair a pattern with a message. Its README sorts problems into four symptoms, each with its own checks.

**If a rule does not trigger**, location comes first. The rule file must exist in the `.claude/` directory at the project root, and the plugin directory is the wrong place for it. Next, verify that the YAML frontmatter has `enabled: true` and test the regex on its own. Running `/hookify:list` reveals whether the rule is loaded. A restart is not needed, because rules should work immediately.

**If the pattern does not match**, try it outside the plugin with Python's `re` module, substituting the real pattern and a sample text:

```bash
python3 -c "import re; print(re.search(r'pattern', 'text'))"
```

Write patterns unquoted in YAML, which avoids escaping issues. Start from a simple expression and add complexity afterwards.

**If import errors appear**, make sure that Python 3 is available:

```bash
python3 --version
```

Then check that the hookify plugin is installed.

**If a hook seems slow**, three adjustments are recommended. Keep patterns simple and avoid complex regex. Replace the event type `all`, which triggers on every event, with a specific one such as `bash` (Bash tool commands) or `file` (the Edit, Write and MultiEdit tools). Finally, limit how many rules are active.

The first two symptoms overlap, since testing the regex separately is one of the checks for a silent rule and the one-line Python command is a way to run that test.